A market-research dashboard shows a live feed of what its agent is doing between tool calls, such as which figures it just compared. After the developer tries the agent on Claude Opus 5.5, some of the longer updates never show up in the feed.

This is a known behavior in Claude Managed Agents (beta). On some models, Claude Opus 5.5 among them, longer text written by the agent between tool calls might not reach the client. Where the client would expect an `agent.message` event, it receives an `agent.thinking` event, and that event carries no text to display.

The remedy is a prompt change. An app that shows these progress updates to users should prompt the agent to keep each one to a short sentence. Checking how progress updates arrive is one of the preparation steps to complete before updating an agent to a new model.